Whether a cost lever pays off for a particular Claude-powered app is settled by measuring it on that app's own eval, the test of its output quality. Numbers obtained elsewhere only hint at the likely pattern of results. That limit applies to benchmark figures about Claude cost levers such as model and effort, which always call for a fresh measurement on the app itself.